Deleting an app through the Zoom Marketplace App API calls for a write permission rather than a delete one. The granular OAuth scopes reference in the Zoom plugin for Claude (anthropics/knowledge-work-plugins) gives `marketplace:write:app` or `marketplace:write:app:admin` for that call. Turning a user's app subscription on or off needs the `:admin` form, `marketplace:write:app:admin`. App creation lists both of those scopes plus a third, `marketplace:write:app:master`.